**When the conflict is simply a conflict**

A radio station's tool lost the reply while publishing a show-notes plugin, tried once more, and was told that the name is taken. The developer needs to know when to stop assuming the first try succeeded.

Claude Platform's Plugins API draws the line clearly. After a resent Create a plugin request, handle `409 plugin_name_taken` as a regular `plugin_name_taken` error in any of three situations:

- The response carries no `details.plugin_id`.
- The plugin with that ID is not yours, including when you cannot tell.
- Its `created_at` is earlier than your first attempt, even after allowing for a gap between your clock and the server's.

In those cases the tool must not continue as though it created the plugin. Only a plugin that is yours and not older than the first attempt counts as the stored upload.